**A mistyped value saved during installation**

Halfway through testing, an administrator at a university library spots a typo. The domain she supplied while installing the tunnel stack for the catalog's MCP server is wrong, and setup has already saved it. Her plan is to ask for a brand-new tunnel and start over.

An MCP tunnel in Claude Enterprise offers a narrower fix. When setup stored a wrong domain or a wrong ID, the stored value itself can be corrected, and Anthropic's "Wrong domain or ID" guide for MCP tunnels gives the procedure.

Starting over costs more. Connect tokens, which let a tunnel client connect and receive requests, each work for one tunnel, and so do setup tokens. An Owner or Primary Owner would have to create new ones in claude.ai. An organization is also limited to 10 tunnels that aren't archived, so the abandoned tunnel would count toward that maximum until it was archived.